A message sent between instances of a Zoom App will not arrive if those instances were never connected. The Zoom plugin for Claude describes the remedy in two steps, both taken ahead of sending: invoke `connect()`, then hold until `onConnect` occurs. With those steps done, the cause of an unreceived `postMessage` in the Zoom Apps SDK has been addressed.